**The Feature Matrix Only alternative in SEP-1730**

Feature Matrix Only was the first alternative that SEP-1730 considered and rejected. SEP-1730 is the Model Context Protocol (MCP) proposal, created 2025-10-29, for classifying MCP SDKs into tiers. Its objection was that feature matrices alone do not communicate maintenance commitment, quality standards or support expectations. The tiering system that the proposal adopted instead combines feature support with quality guarantees, so a tier says something about how an SDK is maintained as well as what it implements.